**Moved from the local-mode HIPAA setup to unified. GitHub and some connectors are off. Where do I fix it?**

An Owner of your Claude Enterprise organization restores these in Organization settings. After a move from the Claude Code and Cowork (local mode) HIPAA configuration to the unified HIPAA configuration, the locations are:

- The built-in GitHub integration: Connectors.
- Other connectors: Connectors, one at a time. Accept the terms, then set tool permissions again.
- Network egress: Capabilities > Code execution.
- "Always allow" for connector tools that make changes: Capabilities > Tool approvals.

Check your own network policy before you restore GitHub or network egress. Either one can open an outbound path from cloud sessions.